After a season of youth soccer, a volunteer coach has many match recordings and wants one reel of every goal for the end-of-year dinner. The VideoDB connector for Claude handles the search and the assembly together. It searches individual videos and searchable libraries by what is said or by what is shown, so a request can target either a visual event or a spoken phrase. Claude then cuts the matching segments and combines them into a highlight reel, a montage or a compilation. The coach would put the matches in her VideoDB library, ask Claude to find the goals across them, and ask for those moments joined into one highlight reel.